`result.error.type` and `result.error.message` hold the details of a failed dynamic workflow run on the `workflow_run.status_ended` event in Claude Managed Agents (beta). They exist only when `result.type` is `"error"`, and the event has no top-level `error` field. The `result` has this shape:

```
{"type": "error", "error": {"type": ..., "message": ...}}
```

The server writes `message` as a short sentence that contains no content from the run, which makes it safe to log.